**Test plan: verifying revocation in a Python back end**

These checks exercise unlinking for Linked billing in Claude Platform OAuth (beta), where a connection (`ocon_…`) ties a customer's Claude organization to a user profile (`uprof_…`). The helper uses `httpx2`, which comes with the Anthropic Python SDK, and reads the app's client assertion JWT from a file.

```python
import os
from pathlib import Path

import httpx2


def revoke(target: dict) -> list:
    assertion = Path(os.environ["CLIENT_ASSERTION_FILE"]).read_text().strip()
    response = httpx2.post(
        "https://auth.claude.com/v1/oauth/revoke",
        json={
            **target,
            "client_id": "clid_01ABcDeFgHiJkLmNoPqRsTuV",
            "client_assertion_type": "urn:ietf:params:oauth:client-assertion-type:jwt-bearer",
            "client_assertion": assertion,
        },
        timeout=10,
    )
    if not response.is_success:
        raise RuntimeError(f"Revoke failed: {response.status_code} {response.text}")
    return response.json()["revoked_connection_ids"]
```

**Case 1, one connection.** Call `revoke({"connection_id": "ocon_01HV9Z"})` on an active connection. Expect that ID in the returned list and no other connection affected. Production code should take this path whenever the ID is stored.

**Case 2, repeat.** Make the identical call again. Expect `[]`, because the connection has already ended, which is why the request is safe to repeat.

**Case 3, whole profile.** Have the test customer approve again without saving the new connection ID, then call `revoke({"user_profile_id": "uprof_01HV9Z"})`. Expect the newer connection to end, since this form covers every connection of the app on the profile, including any made after the IDs were stored.

**Case 4, aftermath.** Wait for the cutoff, which typically takes up to about 10 seconds, and send a request that bills the customer. Expect `403 user_profile_billing_not_authorized`. When the request carries the customer's access token, accept `401 authentication_error` as well. The connection's OAuth tokens no longer work, so assert that cleanup removes them from the secret store.